Nine tools with the prefix `privacy-` are available to an agent for privacy work on session replay: `privacy-create`, `privacy-delete`, `privacy-list`, `privacy-promote`, `privacy-propose`, `privacy-url-list`, `privacy-url-create`, `privacy-network-list` and `privacy-network-create`. They are part of the tool set of the Subtext connector, listed in the Claude marketplace as session replay built for agents.